**Descriptive names that turn out to be off-limits**

A website builder for small restaurants is adding two automated helpers: one edits a site's HTML and CSS, and the other works alongside owners on menus and promotions. A copywriter names them by what they do and submits "Claude Code Agent" and "Claude Cowork Agent".

Both helpers run on Claude Managed Agents (beta), whose branding guidelines rule out four names for partners: "Claude Code", "Claude Code Agent", "Claude Cowork", and "Claude Cowork Agent". Both submissions are on that list, and dropping the word "Agent" only produces the other two. A partner's product should not appear to be Claude Code, Claude Cowork, or any other Anthropic product.

The company can use its own names with no Claude reference, since the branding is optional. In a dropdown, "Claude Agent" is the preferred label, and an existing agent name can take the form "{YourAgentName} Powered by Claude".